**Can I put as much text as I want, in any format, into the free-text parts of my MCP Registry entry?**

No. Free-form fields in the MCP Registry have strict character limits, and they also go through regex validation, meaning the text is checked against a regular-expression pattern. Both constraints exist to prevent abuse. They form one of three spam prevention mechanisms in the registry, which is the official metadata repository for publicly accessible Model Context Protocol (MCP) servers and is currently in preview. The other two mechanisms are namespace authentication, where publishers verify ownership through GitHub, DNS or HTTP challenges, and manual takedown of spam or malicious servers by the registry maintainers.